Forty lines of conversion code keep the conversation history for a car-wash loyalty bot in Go. They rebuild Claude's replies field by field and assemble the points-balance answers by hand.

Three helpers in the Anthropic Go SDK replace that code in a manual tool loop. `resp.ToParam()` converts the `Message` response into a `MessageParam`, and it is appended before the tool calls are processed. `anthropic.NewToolResultBlock(id, content, isError)` builds one `tool_result` block, with the `tool_use` block's `ID` as `id`. `anthropic.NewUserMessage(blocks...)` is variadic and wraps all the results as a single user turn.

```go
messages = append(messages, resp.ToParam())

// inside the ToolUseBlock case, after running the tool
toolResults = append(toolResults,
    anthropic.NewToolResultBlock(block.ID, result, false))

// after all blocks are handled
messages = append(messages, anthropic.NewUserMessage(toolResults...))
```

Rarely, a `tool_use` stop carries no tool call. The loop should then break instead of sending an empty user message.